A platform engineer filling out a configuration file keeps looking for the line where her error tracker's access token should be pasted. There isn't one, yet the agent is supposed to read errors at night with nobody signed in.

In the sentry-autofix quickstart from anthropics/claude-quickstarts, Claude Managed Agents sessions started by a webhook need their own Sentry credential, and it is kept in an Anthropic vault. She runs:

```bash
./agents/setup.sh
```

That script runs `npm run sentry-login`, which prints a URL, obtains an OAuth grant with PKCE, and writes the access and refresh tokens to the vault. No Sentry token goes into `.env`, a command-line argument, or the agent prompt. In a session, an MCP proxy injects the Sentry tokens, so code in the sandbox can use them but cannot read them.